# Help desk tickets: Claude Desktop after the December 2026 updates

These replies were written for a third-party (3P) deployment. A `marketplace.json` file is a plugin marketplace's list of plugins.

**"A plugin I removed came back."**
Since v19.9903.0 (2026-12-10), the app has reinstalled plugins marked `required` in a `marketplace.json` on the organization's gateway or configuration server at each sync, and people can't remove them. An administrator can mark the plugin `auto_install` to make it removable.

**"A plugin stopped loading in the Claude tab."**
Check whether its marketplace still lists it. As of v19.28495.1 (2026-12-15), a plugin missing from its `marketplace.json` stopped loading in the Claude tab, as it did in Code. Plugins taken off a list earlier stopped at that update.

**"Our saved Salesforce entry says `claude-prod`."**
Change it to `claude-prod-ga`. In v19.28495.1, the Salesforce marketplace preset switched to Salesforce's generally available plugin, and entries saved earlier needed this edit.

**"I can't group the sidebar by project."**
Group by > Project was removed from the Claude tab's sidebar as of 19.9903.0. Pinning the project shows its tasks together there.

**"What happened to Edit on a message I just sent?"**
Version 19.9903.0 reverted the Edit button on chat messages that wait for Claude's reply. That change was a general one, not limited to 3P deployments.